Signal aggregation is a function that Claude performs in Apollo's sales engagement platform, according to Anthropic's customer story. Claude combines data from Apollo's database with external signals such as recent news, company events and hiring patterns, so that messages reference timely, relevant information about each prospect. External tools pull the signals. Tyler Phillips, Apollo's AI Product Lead, said of Claude, "It functions as our intelligent aggregation model." The story names Claude 3.5 Haiku as the generator of Apollo's outbound messages.